**Quick check on the Claude API: updating a federation rule is a POST to the same URL I use to fetch it, correct?**

Correct. Get Federation Rule and Update Federation Rule share a path and differ by method, while archiving adds a suffix:

```
GET  /v1/organizations/federation_rules/{federation_rule_id}
POST /v1/organizations/federation_rules/{federation_rule_id}
POST /v1/organizations/federation_rules/{federation_rule_id}/archive
```

In order, these retrieve, update and archive one rule identified by `federation_rule_id`. An Admin API key is not accepted for any of them. Send an OAuth access token scoped to `org:admin`, obtained from `ant auth login --scope org:admin` or from a workload identity federation rule.